**Decision guide: what may change in an algorithmic-art piece?**

Anthropic's algorithmic-art skill, published in the anthropics/skills repository, has Claude turn a request into p5.js generative art. These questions sort out what Claude may invent and what it must hold steady.

*Is it branding, seed navigation or the file format?* Then it is constant. The skill fixes three things in every artwork: Anthropic branding (colors, fonts, layout), seed navigation, which is always present, and delivery as a self-contained HTML artifact.

*Is it the algorithm, the parameters, the UI controls or the visual outcome?* Then it is variable. These follow from the five-step process: interpret the aesthetic the user wants, write an algorithmic philosophy of 4-6 paragraphs describing the computational approach, implement it in code, choose tunable parameters, and build sliders or inputs to match. The skill tells Claude to trust creativity and let that philosophy guide the implementation.

*Is the flow field example close enough to reuse?* No. The skill says not to copy it and to build what the philosophy demands, while keeping the template's exact UI structure and Anthropic branding.

*Can a pattern be chosen from `templates/generator_template.js`?* No. That file is a reference for p5.js best practices, showing how to organize parameters, use seeded randomness and structure classes. It is not a pattern menu, and algorithms built on its principles go inline in the HTML artifact, not in separate .js files.

*Does the user want specific variations highlighted?* Add seed preset buttons, such as "Variation 1: Seed 42" and "Variation 2: Seed 127", and a "Gallery Mode" of side-by-side seed thumbnails, all in the same artifact.